**Reaching Microsoft 365 without routing data through Anthropic**

An organization that wants Claude to reach Microsoft 365 while keeping Microsoft 365 data and tokens off Anthropic's infrastructure can have each device talk to Microsoft itself. The user authenticates with Microsoft Entra on their own machine, and a local process sends requests straight to Microsoft Graph. Whatever Claude reads still joins the conversation, so the organization's inference provider receives it. In Claude Desktop on 3P, the component that works this way is called the local Microsoft 365 connector.